**Q: Italics, square brackets, angle brackets: what do they mean in the clinical-trial-protocol skill's template?**

FDA-Clinical-Protocol-Template.md, the template in the anthropics/healthcare clinical-trial-protocol skill, contains two types of text and marks them differently. Instruction/explanatory text appears in *italics* and tells the writer what content belongs in a section. Example text is indicated in [regular font] and is sample wording meant to aid protocol writing.

Angle brackets are a marker used within example text, not a third type. Wherever `<angle brackets>` appear in an example passage, specific information has to be inserted at that spot.